**Q: Before I release a Claude Code slash command to strangers, what should I verify about usability and packaging?**

Two categories of the pre-release checklist in the plugin-dev plugin's command-development skill (marketplace-considerations reference) answer this, with five items each. User Experience asks for a clear description, helpful error messages, examples, a good first-run experience and complete documentation. Distribution asks that no paths are hardcoded, dependencies are documented, configuration options are clear, the version number is set and the changelog is updated.

```markdown
User Experience:
- [ ] Clear description
- [ ] Helpful error messages
- [ ] Examples provided
- [ ] First-run experience good
- [ ] Documentation complete

Distribution:
- [ ] No hardcoded paths
- [ ] Dependencies documented
- [ ] Configuration options clear
- [ ] Version number set
- [ ] Changelog updated
```